# Choosing how to write a Claude Code plugin dependency entry

Each item in a Claude Code plugin's `dependencies` array is either a string or an object. Two questions settle the form: whether the version matters, and which marketplace holds the dependency.

| Your situation | Entry |
| :- | :- |
| Any version, same marketplace | `"audit-logger"` |
| Another marketplace, string form | `"audit-logger@your-shared-marketplace"` |
| A tested range, same marketplace | `{ "name": "secrets-vault", "version": "~2.1.0" }` |
| Another marketplace, object form | `{ "name": "audit-logger", "marketplace": "your-shared-marketplace" }` |
| A range that admits pre-releases | `{ "name": "secrets-vault", "version": "^2.0.0-0" }` |

**If any release will do,** write the plugin name alone. A bare string accepts any version, and the `"name@marketplace"` spelling resolves the name in another marketplace.

**If you need a constraint,** use the object. Its fields are strings: `name` is required and matches the dependency's marketplace entry, `version` holds a semantic-version range, and `marketplace` names a different marketplace to search. Without `marketplace`, the lookup happens in the declaring plugin's own marketplace.

**If you need a beta,** opt in. A range ignores pre-release versions such as `2.0.0-beta.1` until you add a pre-release suffix, as in `^2.0.0-0`.

**If the dependency is in another marketplace,** naming that marketplace isn't enough. An allowlist governs these dependencies, and by default Claude Code won't install them, which keeps a marketplace from silently adding plugins from a source the user never reviewed. The exception is a dependency that the user already has installed and enabled at the same scope.